A production report should not show a suspected failure cause as settled before a technician has confirmed it. To prevent this, the downtime record states outright that the diagnosis is still advisory. Ownership works the same way for preventive maintenance (PM): the planner owns the schedule, so a proposed adjustment reaches the planner only as a draft. Both rules are approval gates of the breakdown-diagnosis skill, which is part of the Claude for Manufacturing plugin from Anthropic.